**Q: Inside Gradial itself, I assume Claude is just an engineering tool?**

It reaches beyond engineering. According to Anthropic's case study of Gradial, the enterprise marketing execution startup, Claude Code shifted how the engineering team works, and Cowork brought that same capability to the rest of the organization. Gradial's sales and marketing teams adopted Claude for everything from understanding product issues to tracking a rapidly growing customer base. Co-founder and CEO Doug Tallmadge described the effect this way: "When you're scaling as fast as we are, having that kind of capability across every team is a force multiplier." This internal use is in addition to Claude's role inside the Gradial product.